To save effort, a developer at a cinema chain wrote one helper that appends the same "show me the effective values" query flag to every call about Claude in Slack. Reads work, but every update now fails with `400`.

The flag is `include_inherited` in the Claude Tag API, which is in beta for Claude Enterprise organizations only. It belongs on `GET` requests. Sending it with a setup or an update returns `400`, and so does any value that isn't a boolean. Setup and update responses always hold stored values.

Stored values are also what a read returns by default, when `include_inherited` is `false`: only what that channel or workspace itself stores, and `null` for each setting that it doesn't. The fix is to drop the flag from writes, then follow with a `GET` using `include_inherited=true` when effective values are needed.